**If I have Claude differentiate my history lesson with the k12-lesson-differentiation skill, will it paste the primary documents into the worksheets for me?**

The skill instructs Claude not to do that. The social studies reference for `k12-lesson-differentiation`, in the anthropics/k12-teacher-skills repository, has a copyright rule that forbids reproducing primary source text verbatim. The same ban covers curriculum source-set descriptions. Claude is told to provide citations and pointers only, so a worksheet would direct students to a document and would not reprint it. The rule has a second part: the analysis tasks that students see must be original.